**Pairing session: a summary that ends mid-sentence (Claude Messages API, Python SDK)**

**Dana:** My summarizer printed half a sentence, yet my `except` block never ran.

**Ravi:** Nothing failed. `anthropic.APIStatusError` is for failed requests, and you branch on `e.status_code` there: 429 means the rate limit was exceeded, 500 means a server error. A short answer is a successful response, so read `response.stop_reason` inside the `try`.

**Dana:** It says `max_tokens`.

**Ravi:** Then your token limit truncated the output. The other truncation value is `model_context_window_exceeded`, for a response that fills the context window. Either continue generating from the stopping point, or tell the reader that the text is partial.

**Dana:** A notice is enough here.

**Ravi:** You haven't enabled Resumable Messages, the beta with its own truncation steps, so this works:

```python
import anthropic

client = anthropic.Anthropic()

def handle_truncated_response(response):
    text = next((block.text for block in response.content if block.type == "text"), "")
    if response.stop_reason in ["max_tokens", "model_context_window_exceeded"]:
        if response.stop_reason == "max_tokens":
            note = "[Response truncated due to max_tokens limit]"
        else:
            note = "[Response truncated due to context window limit]"
        return f"{text}\n\n{note}"
    return text

try:
    response = client.messages.create(
        model="claude-opus-5-6",
        max_tokens=1024,
        messages=[{"role": "user", "content": "Summarize the history of chess."}],
    )
    print(handle_truncated_response(response))
except anthropic.APIStatusError as e:
    match e.status_code:
        case 429:
            print("Rate limit exceeded")
        case 500:
            print("Server error")
```

**Dana:** What if the response has no text block?

**Ravi:** The second argument to `next` covers that, and `text` becomes `""`. Otherwise you get the first text block. For stop reasons outside that list, the helper returns the text with no note added.